**We keep a Python repo and a TypeScript repo in sync. How much do the Claude WIF admin namespaces differ between them?**

Only one of the three names changes. Workload Identity Federation (WIF) has service accounts (non-human identities), issuers (registered OIDC providers), and rules (bindings from an issuer to a service account). The Anthropic SDKs expose them like this:

| Resource | Python | TypeScript |
| --- | --- | --- |
| Service accounts | `client.organization.service_accounts` | `client.organization.serviceAccounts` |
| Issuers | `client.organization.federation.issuers` | `client.organization.federation.issuers` |
| Rules | `client.organization.federation.rules` | `client.organization.federation.rules` |

Service accounts sit directly under `organization`, with snake case in Python and camel case in TypeScript. Issuers and rules sit under `federation` and are spelled identically. Both SDKs send the `org:admin` access token from `ANTHROPIC_AUTH_TOKEN`.